**Q: I asked the Claude Enterprise per-user cost report for 09:45 to 17:20 UTC with no bucketing. I assumed it would cover exactly those minutes, but the totals look off. What window did I really get?**

You got 09:00 to 17:00. When you call the legacy `GET /v1/organizations/analytics/user_cost_report` endpoint without `bucket_width` (the parameter that splits results into time buckets), each row aggregates the entire requested range, and both `starting_at` and `ending_at` are first rounded down to the hour. Your 09:45 start became 09:00, and your 17:20 end became 17:00. The rows won't show this adjustment, because their own `starting_at` and `ending_at` fields are null when `bucket_width` is omitted.